**I'm building a chat UI on the TypeScript Agent SDK and want to attach the streaming reply to the right message right away. Must I wait for the final result?**

You don't have to wait. From Agent SDK v0.3.246, Claude Code puts `user_message_uuid`, the echoed `uuid` of the message being answered, on the turn's first reply. It appears on the first assistant message. With `includePartialMessages` enabled, it also appears on the first stream event whose `event.type` isn't `ping`.

Check your version if you stream partial messages. Before v0.3.269, with `includePartialMessages`, Claude Code set the field on that first stream event only, or on the first assistant message when the turn streamed nothing. On those releases, code that looks only at assistant messages misses the echo on streamed turns. The message you sent must have a `uuid`.